The Claude Academy course "AI Fluency for small businesses" accommodates learners who are new to Claude, Anthropic's AI assistant. Each exercise comes with clear guidance to help them get started. Since the course has learners practice by working directly with a language model and its examples feature Claude, a newcomer can follow that guidance without earlier experience of the assistant.